Prophecy DataGPT, a Claude plugin, is illustrated by Prophecy with the question "Which regions are behind on pipeline this quarter?" In that example, DataGPT pulls CRM exports and warehouse tables, cleans and matches the records, and applies the user's rules. It returns the answer along with the visual workflow behind it. From there the user can inspect any step, open the code, or say in plain language what should change.